Xo is the connector that comes with the XO Medtech plugin for Claude. It connects to `mcp.xomedtech.com`. The plugin's marketplace listing shows Xo under "What's included", next to five skills for outreach work on XO Medtech campaigns, such as `campaign-health-check` and `push-approved-to-crm`.